**Talk to Claude button in Claude Desktop's Code tab**

**Talk to Claude** is a button that can appear in the prompt box of the Code tab, which is where Claude Code lives in the Claude Desktop app. Its icon shows five vertical bars with the tallest in the middle. Clicking it starts a voice call: Claude replies aloud and forwards what you ask for to the current session. Permission prompts and plan approvals are not handled by voice, so you answer them on screen. Click **End call** to hang up. Voice calls are a public beta for Pro, Max, Ultra, and Team plans.